Lena is adding a call to her team's shared HTTP client to change a user profile's Google encryption key and bucket settings. The client sets headers in one place, and she needs to know which values to configure.

The call is Update Google-Managed Data Controls, a Claude API beta endpoint at `POST /v1/user_profiles/{user_profile_id}/providers/google/data_controls`. Its example curl request carries four headers:

```bash
-H 'Content-Type: application/json' \
-H 'anthropic-version: 2026-10-21' \
-H 'anthropic-beta: user-profiles-2026-09-04,google-managed-data-controls-2026-09-01' \
-H "Authorization: Bearer $ANTHROPIC_API_KEY"
```

The `anthropic-beta` line lists two beta names separated by a comma, one for user profiles and one for Google-managed data controls. The API key travels as a bearer token in `Authorization`. One further header, `anthropic-workspace-id`, is accepted by the endpoint as an optional string, and the example request leaves it out.